On the last day of a contract, Tomás has to hand back a borrowed laptop. He wants his Claude Code sign-in to be ended on the server as well as on the machine, and the office connection has been dropping all afternoon, so he doubts that one attempt will get through.

Claude Code's terminal gives him two ways to sign out: the `/logout` command inside a session, or this command from the shell:

```bash
claude auth logout
```

Version 2.1.326, released on November 16, 2026, improved both in the terminal. They began to retry revoking the login, and, if the server doesn't confirm the revocation, to say where to revoke it. Tomás should read the output before closing the lid: when confirmation is missing, the message tells him where he can revoke the login himself.